**Does a Claude smart report go through every conversation my team had? How is it put together?**

It works from a sample, so not every conversation is read. After someone defines the scope of a smart report on Claude Enterprise (the team, time range, products, focus areas and any custom questions), Claude reads a sample of the transcripts that fall within it. Claude sorts those into workstreams and into types of outputs, attaches spend to each group, and then writes up its findings. Any session that Claude identifies as involving a restricted topic, personal conversations included, contributes only to aggregate analysis and has no summary.